**`"ask"` in a `toolPolicy`**

`"ask"` is a `toolPolicy` value for a `managedMcpServers` entry in Claude Desktop on 3P (third-party deployments). Every call Claude makes to a tool with this value needs approval, and the prompt offers no approval lasting for the session or longer. A plugin's hook can answer the prompt in the user's place, however. Turning off user hooks limits the hooks that run to those your Claude Code managed settings provide. The tool name here is a placeholder.

```json
"toolPolicy": { "example_tool": "ask" }
```